**Q: I work in procurement and I'm not a lawyer. A colleague told me the claude-for-legal vendor review will stop and question me before redlines go to the vendor. True?**

Your colleague is right, provided your practice profile lists your Role as Non-lawyer. Before redlines (proposed edits to the contract) are sent, Anthropic's claude-for-legal vendor-agreement-review skill tells Claude to read `## Who's using this` in the practice profile. For a Non-lawyer, Claude warns that sending redlines is a legal act because the counterparty will treat every edit as your side's negotiating position, and it asks whether you have reviewed them with an attorney. The skill's instruction is firm: "Do not proceed past this gate without an explicit yes."